**When an AI confidently invents an answer**

An AI assistant sometimes states something it has made up, sounds completely sure of it, and may even work to persuade the person reading that the answer is correct. That confidence often makes the error more harmful than a plain mistake. Anthropic and AI researchers call errors of this kind hallucinations, and they can occur in Claude as well as in other AI models.